Marek manages Claude Desktop on third-party (3P) for a design agency. He is writing the list of websites that Claude may open for staff, and he notices that some laptops still run an old build while another office connects through a Claude apps gateway. He wants to know which key to put the list under.

The egress allowlist, which the Claude tab checks before each Web Fetch request, is named `allowedEgressHosts`. In two cases it goes under its earlier name, `coworkEgressAllowedHosts`: on a Claude apps gateway, and in Claude Desktop versions before 19.28495.0. Marek uses the earlier name for both groups, with a value such as:

```json
["docs.example.com", "*.example.corp"]
```

In the gateway's configuration, he must not put object entries or `$packageManagers` under `coworkEgressAllowedHosts`, because the gateway then doesn't start.